If Claude can run commands in two places, it needs a prompt that helps it tell them apart, because the two share no state. One place is Anthropic's sandboxed container. The other is the bash session that the application keeps locally. This situation arises in the Claude API when the code execution tool, which uses the container, is offered together with the bash tool, which uses the local session.